**Three cases, checked in order, for a restored tunnel certificate**

Which host you are on, and who supplies the certificate, decide how to refresh a possibly expired server certificate after restoring `data/` for a Claude Enterprise MCP tunnel on Docker Compose. Ask first whether the install uses your own server certificate; if so, copy in the current one and stop there. Next, if this is an added host, take a copy of the first host's certificate. Only the remaining case, the first host, renews, from the deployment directory:

```bash
docker compose run --rm -T setup renew-cert --output=dir:/data --renew-before=720h
```